Subagents in Claude Code maintain isolated context, which prevents information from earlier tasks from interfering with new analysis. Anthropic's CLAUDE.md guide (November 25, 2025) illustrates the need with a developer who has debugged a complex authentication flow and then wants a security review of the same code. The guide warns that the debugging details color Claude's security analysis, potentially causing it to overlook issues or focus on concerns that were already resolved.